An internal tools engineer named Amara is filling a dropdown so that product teams can pick a model for their agents without mistyping it. The value goes into the `model` field of Create Agent (`POST /v1/agents`), the beta Managed Agents endpoint of the Claude API, which requires the `managed-agents-2026-04-01` beta header.

Model strings listed for that endpoint include these:

- Opus: `claude-opus-5-6`, `claude-opus-5-5`, `claude-opus-5`, `claude-opus-4-8`, `claude-opus-4-7`, `claude-opus-4-6`
- Sonnet: `claude-sonnet-5-6`, `claude-sonnet-5-5`, `claude-sonnet-5`, `claude-sonnet-4-6`
- Fable: `claude-fable-5-2`, `claude-fable-5-1`, `claude-fable-5`
- Haiku: `claude-haiku-5-5`, `claude-haiku-4-5`, `claude-haiku-4-5-20251001`

Amara leaves out `claude-opus-4-5` and `claude-opus-4-5-20251101`, which are also listed but are deprecated and reach end-of-life on January 22, 2027. Because the field's type also admits a plain string, she adds a free-text option.